Yusuf writes monitoring outputs that report why a deployment paused and why a telemetry export is switched off. He never sets these values himself, so he wonders whether the upgrade from the first provider release affects him.

It does. Anthropic Terraform provider 0.2.0 (2026-12-15) turned string attributes into objects, including three read-only ones:

- `paused_reason.error.error` on `anthropic_beta_deployment`
- `state.disabled.reason` on `anthropic_beta_telemetry_destination`
- `attachment` on `anthropic_external_key`

Because they are read-only, only expressions that read them change. Data sources changed as well: the same attributes where a data source has them, and others including `source` on `anthropic_rbac_role`, `anthropic_rbac_roles`, `anthropic_beta_rbac_role` and `anthropic_beta_rbac_roles`, and `limits.source` on `anthropic_workspace_rate_limits`. Yusuf edits each expression in the style of `model.effort == "high"` becoming `model.effort.high != null`, since an unedited string comparison raises no error.